When the end goal is a slide for the board, a user can go straight to that deliverable. After building a revenue-versus-economy chart, Claude Cowork can assemble it into a formatted PowerPoint slide with the key figures and bullets to use as talking points. The user chooses the destination, a board-prep folder for example, and Claude saves the finished slide there.